**Q: If I'm reading it correctly, the Zoom plugin's chatbot example tells Zoom "success" before the bot has even replied to the user. Is that what happens?**

Yes. In the Zoom plugin's Team Chat chatbot example, both `handleBotNotification` (slash commands and direct messages) and `handleButtonClick` (button clicks) send the HTTP 200 response straight away. Only afterwards do they process the command or click, asynchronously, inside a try/catch.

```javascript
// Respond immediately
res.status(200).json({ success: true });

// Process command asynchronously
try {
  // send the reply
} catch (error) {
  console.error('Error processing command:', error);
}
```

When that later work fails, the error is written to the console and the response already sent to Zoom stays as it was. The click handler does the same, logging "Error processing button click:".